**Q: We have no pager hooked up. A Slack @-mention from oncall-kit should cover us overnight just as well, shouldn't it?**

It won't. Anthropic's `oncall-setup` skill warns that Slack @-mentions don't penetrate Do-Not-Disturb, so an @-mention fallback is only business-hours-grade coverage, and Claude must tell the team this before they choose it.

A fallback applies when a page-severity finding can't page, either because no `pager` is bound in `STACK.md` (the file mapping capabilities to connected tools) or because the page call fails. The Interview phase offers three options: @-mention the escalation group in the on-call channel, post to a designated always-watched channel, or hold for the morning log. That last one is described as sane only for teams with no off-hours expectations. The choice is recorded in `ONCALL.md`, and Claude is never to invent a fallback mid-incident.